**Get File Metadata on Claude Platform on AWS**

On Claude Platform on AWS, the beta Get File Metadata endpoint is called at a regional host, `aws-external-anthropic.$AWS_REGION.api.aws`, with a SigV4-signed request. Curl's `--aws-sigv4` option does the signing, `--user` supplies the AWS access key ID and secret access key, and headers carry the session token and the workspace ID.

```bash
curl https://aws-external-anthropic.$AWS_REGION.api.aws/v1/files/$FILE_ID \
    -H 'anthropic-version: 2026-10-21' \
    --aws-sigv4 "aws:amz:$AWS_REGION:aws-external-anthropic" \
    --user "$AWS_ACCESS_KEY_ID:$AWS_SECRET_ACCESS_KEY" \
    -H "x-amz-security-token: $AWS_SESSION_TOKEN" \
    -H "anthropic-workspace-id: $ANTHROPIC_AWS_WORKSPACE_ID"
```